**Q: I recall New York being an outlier on trade secret law. Does the claim-chart template in claude-for-legal flag that?**

Your recollection matches the template. The trade secret misappropriation (DTSA / UTSA) entry in the claim-chart skill's element templates, part of Anthropic's claude-for-legal repository, carries a jurisdiction caveat saying that the UTSA is adopted in most states but not in New York, which follows the common-law Restatement of Torts § 757 approach. It names Massachusetts as the other exception, citing MUTSA. Two further cautions sit in the same caveat: the DTSA requires an interstate nexus, and preemption of related common-law tort claims varies. These are the template's statements, and the file asks users to confirm the controlling statute or pattern jury instruction for their jurisdiction before mapping.